**What am I supposed to return from a `ui.render` hook in a Claude Code mod? A string? And where do the components come from?**

Return an element tree: a description of what to draw, built from boxes, text, and controls nested in one another. Claude Code fires `ui.render` when it's about to draw a render site, such as a pane. Inside the hook, get the elements from `$.ui.resolve(e)`. Each one is a function that takes props, with nested elements and strings in `children`:

```javascript
const { Box, Text, Button } = $.ui.resolve(e)

Box({
  flexDirection: 'row',
  children: [Text({ children: ['Count: 0'] })],
})
```

If your module is a `.tsx` or `.jsx` file, you can write the tree as JSX instead, as long as you destructure the elements from `$.ui.resolve(e)` first.